**Q: Which Claude Managed Agents event gives me a running total for the whole session? I need tokens, money and time in one place.**

A: Look for `session.usage`. It is a snapshot of everything the session has consumed so far, so its numbers are cumulative rather than per request. One event holds five things:

- the session's token totals
- `list_cost`, the session's tracked list cost
- `active_seconds`, the figure that runtime cost is priced on
- `server_tool_use`, the counts for web search and web fetch requests
- `budget`, an echo of the session's budget

The `budget` echo is present only when the session has a budget set, so a parser has to tolerate its absence. For a breakdown by individual model request, read the `model_usage` field of `span.model_request_end` events instead.